**Q: Need to cut off one member's Microsoft 365 connector sign-in. How, and how fast?**

For the Claude for Government Microsoft 365 connector, revoke the member's sessions in the Entra admin center. If the member uses brokered sign-in (through the operating system's account picker), you can instead remove the account from the device, in Windows Settings under **Accounts > Access work or school** or in macOS Company Portal.

Timing for revoked sessions depends on version and coverage. On Claude Desktop 1.49585.0 or later, it takes effect within minutes where Microsoft's Continuous Access Evaluation applies. Where that feature doesn't apply, and on earlier versions of Claude Desktop, it takes effect once the member's current access token expires.